An organization verified through one of Anthropic's verification programs, for example the Cyber Verification Program, may wonder whether choosing the verified-access model means giving up fast mode. It doesn't. For requests made with the Messages API, fast mode is offered on Claude Fable 5.2 and also on the model that shares its capabilities, Claude Mythos 5.2, whose Claude API ID is `claude-mythos-5-2`. Confirm platform support for that model separately.